The maintainer of a command-line tool written in C has decided to move the whole program to another language and keep no C afterward. He wants to know whether a structured process fits a job like that.

His job is the kind that Anthropic's Claude Code Migration Kit is for. Its README says to use the kit "when the move is total — when every file must cross and the old language ends up deleted." The contrast it draws is JavaScript→TypeScript, where adoption can go file by file with no parallel codebase and the kit is mostly unnecessary.

His first move is to open Claude Code in his repo and paste `prompts/00-feasibility.md` with its placeholders filled. That prompt produces a read-only report ending in a verdict. The kit defaults to structure-preserving migrations, meaning the same architecture and data structures in a new language.